**CI job got cancelled mid-apply. Anthropic Terraform provider. Cleanup steps?**

First check whether the object that was being created exists. An interrupted apply, like a create that hit a server error or a dropped connection, can leave a real object missing from Terraform state. If it exists, import it. For a workspace, the `import` block looks like this:

```hcl
import {
  to = anthropic_workspace.research
  id = "wrkspc_01AbCdEf23GhIj"
}
```

Each resource's reference page on the Terraform Registry shows its import ID. Run `terraform plan` to check the result, then `terraform apply` to finish the import. If you skip the import, the next apply can create a duplicate or fail.